**Retrying After a Failure: Create Bundle Compared with Create Bundle Credential**

Two create requests for Claude Tag Bundles in Anthropic's beta organization API need opposite handling after a timeout or a 5xx error. A Bundle is a named object with a description and instructions, and a credential is one of the things it can hold.

| | Create Bundle | Create Bundle Credential |
|---|---|---|
| Request | `POST /v1/organizations/claude_tag/bundles` | `POST /v1/organizations/claude_tag/bundles/{bundle_id}/credentials` |
| If the first attempt had succeeded | A repeat creates a second Bundle | A repeat returns 409 |
| After a timeout or 5xx | Wait briefly, list the Bundles, then decide | Send the request again |

Create Bundle duplicates because two Bundles are allowed to share a `display_name`. A caller whose request timed out should therefore pause briefly and then call List Bundles (`GET /v1/organizations/claude_tag/bundles`) before resending. That list is sorted by `created_at` with the newest first, and it omits Bundles that Claude Tag manages for itself. Any Bundle made by Create Bundle starts with no grants and no attachments. The endpoint also has a ceiling: once the organization has 400 or more Bundles, the request returns 400.

Create Bundle Credential can be repeated without a lookup, since a 409 response reports that the credential was already stored. Storage says nothing about whether the secret works, because the secret is not tried against the service. No response returns the secret either, so it cannot be read back for checking.